**Q: I expected to update a single Zoom Mail message with PUT or PATCH on its ID, the usual REST way. Does that work here, and how do I trash or restore one?**

No, the Zoom Mail API lists only two methods on `/emails/mailboxes/{email}/messages/{messageId}`: GET (`get_email`) and DELETE (`delete_email`). According to the Mail reference in the partner-built Zoom plugin for Claude, in Anthropic's knowledge-work-plugins repository, updating, trashing and restoring are POST requests to sub-paths:

```
POST /emails/mailboxes/{email}/messages/{messageId}/modify
POST /emails/mailboxes/{email}/messages/{messageId}/trash
POST /emails/mailboxes/{email}/messages/{messageId}/untrash
```

`/modify` is `update_email` and updates the specified email. `/trash` is `trash_email` and moves it to the TRASH folder. `/untrash` is `untrash_email` and moves it back out of TRASH.